**Installing the Prior Auth Review sample skill in Claude Code**

*I work in Claude Code all day. Do I have to do the ZIP download and upload routine to get the prior auth skill?*

No, the ZIP upload is the route for Claude.ai. In Claude Code, you install the Prior Auth Review sample skill with two commands, run in this order:

```
/plugin marketplace add anthropics/healthcare
/plugin install prior-auth-review@healthcare
```

The first command adds the `anthropics/healthcare` plugin marketplace, and the second installs `prior-auth-review` from it. This is a sample skill intended as a starting point for customization, so review its README.md file before using it. A human reviewer is meant to verify the initial checks that it performs on a prior authorization request packet.